A customer-owned Cloud Storage bucket for Claude on Google Cloud's Agent Platform can fail verification on `project_not_verified`, `probe_failed`, `kms_key_refused`, `grant_mismatch`, `deletion_policy`, `lifecycle_rules`, `bucket_settings`, `versioning`, `encryption`, `location_mismatch` or `label_mismatch`. Further values may be introduced by Anthropic, so this set is not final. In the Claude API's beta Google-managed data controls, each of these appears as the `check` value of an entry in a storage region's `failed_checks` array.